Choosing between Claude's two interface tools depends on where the work happens. When Claude has to look at desktop screenshots and respond with mouse and keyboard input, the task belongs to the computer use tool. When the job is moving between webpages, reading their content, and interacting with them, the browser use tool fits. Beta toolsets in the Anthropic Python and TypeScript SDKs run either one.